Anthropic's support-desk prompt-audit evaluation tested how system prompts written for an older Claude model behave on a newer one. It used 44 support tickets with deterministic grading and six system prompts. Each prompt was the same clean prompt plus one pattern common in prompts written for Claude Opus 4.8 and Claude Sonnet 4.6. When the prompts written for Claude Opus 4.8 ran unchanged on Claude Opus 5, the cost per ticket was 36% higher than on Claude Opus 4.8, and accuracy did not change.